Omar, a freelancer on the Max plan, needs Claude to run his chatbot's tests inside a Claude Code cloud session, and those tests call the Claude API with his Claude Console key. Starting the week of December 14, 2026, Anthropic-hosted sessions with **None** or **Limited** network access fail some of those calls, because a Console key counts as another organization's credential.

The fix is on the plan's **Capabilities** page, where he can allow his Console organization or every organization. On Pro, Max, and Ultra, that page is **Settings > Capabilities**. On Team and Enterprise, an Owner makes the change at **Organization settings > Capabilities**. Allowing every organization isn't recommended. If the page doesn't let Omar allow organizations, or the calls still fail, he runs the program outside the session. The same goes for programs that create or change Managed Agents resources.